**Q: I hit Stop in the Chat SDK × Claude Managed Agents research analyst demo, asked something new, and the answer took ages. Did it hang?**

A: A slow next answer is expected after Stop and should not be read as a hang. In this quickstart (`managed-agents/chat-sdk` in `anthropics/claude-quickstarts`), the Stop button replaces Send while a turn runs, and pressing it only aborts the browser's request. The bridge, which is the server code that forwards events from the Managed Agents session to the chat, does not watch that abort signal. The turn you stopped therefore keeps running server-side. A message sent right afterwards queues behind that turn, so its answer has to wait for the abandoned research to finish first.